**Q: My admin tooling reads `name` from RBAC roles through the Anthropic Java SDK. That's still the field to use, right?**

A: No, `name` is deprecated. Version 2.69.0 of the Anthropic Java SDK, released on 2026-10-07, added `display_name` to RBAC (role-based access control) roles and deprecated `name`, so move your code to `display_name`.

A few other additions came with 2.69.0. The operation that lists workspaces gained an `include_default` parameter. The `web_fetch` tool config in Claude Managed Agents gained `url_sources`. The release also added typed tool calls for the computer and browser toolsets.